Naming one location when creating an environment variable credential switches the other one off. A developer using Claude Managed Agents vaults (beta) who passes `{"header": true}` gets header substitution only, since the unmentioned `body` field falls to `false`. Naming nothing has the opposite effect: a create request with no such object enables substitution in headers as well as bodies. The object with these two default rules is `injection_location`, so a narrow credential requires sending it explicitly.